No Mythos model, nine other models and a beta label describe classifier refusals (requests declined by safety checks) in Claude's agent product on two platforms. The nine are Claude Haiku 5.5, Claude Sonnet 5.6, Claude Sonnet 5.5, Claude Opus 5.6, Claude Opus 5.5, Claude Opus 5, Claude Fable 5.2, Claude Fable 5.1 and Claude Fable 5. A team comparing the two finds nothing added or dropped between Managed Agents on the Claude API and Managed Agents on Claude Platform on AWS.